**Questions about maintaining a Claude internal help contact**

On Claude Team and Enterprise plans, Primary Owners and Owners can name an internal help contact: a person or team in the organization whom members approach about access, seats and managed features, shown in Settings > Account. These questions tend to come up after the first setup.

*Our help desk has a new address. How do we update the contact?*
Open the Internal help contact section, edit the fields, and save again.

*The team was renamed. How long can the displayed name be?*
Name (optional) takes up to 100 characters and can hold either a person's name or a team's. It can also be left empty.

*How do we stop using a contact altogether?*
Click "Remove contact" in the Internal help contact section. Members then go back to seeing the Primary Owner's name and email.

*A contractor belongs to our organization and to another one. Which contact do they get?*
They see the contact for the organization they're currently using, so ours appears while they are using our organization.

*Will members find the updated contact on their phones?*
Not in the Claude mobile apps, where the internal help contact doesn't appear.